# Worked example: merge, watermark and password-protect a PDF

This example chains three recipes from the `pdf` skill of the research-agent demo (repository anthropics/claude-agent-sdk-demos). Two PDFs are joined, every page is stamped with a watermark, and the result receives passwords.

**Step 1: merge.** The skill lists pdftk as a command-line tool to use if it is available. Assuming it is installed, one command joins the files:

```bash
pdftk file1.pdf file2.pdf cat output merged.pdf
```

The same tool splits a PDF with `pdftk input.pdf burst` and rotates a page with `pdftk input.pdf rotate 1east output rotated.pdf`, though this example needs neither.

**Step 2: watermark.** The skill does this with the Python library pypdf. The watermark is the first page of its own PDF. Each document page is combined with it through `merge_page` and then handed to a `PdfWriter`.

```python
from pypdf import PdfReader, PdfWriter

watermark = PdfReader("watermark.pdf").pages[0]

reader = PdfReader("merged.pdf")
writer = PdfWriter()

for page in reader.pages:
    page.merge_page(watermark)
    writer.add_page(page)

with open("watermarked.pdf", "wb") as output:
    writer.write(output)
```

The output file is opened in `"wb"` mode before `writer.write(output)` saves it.

**Step 3: add passwords.** The pypdf recipe for protection copies all pages from a reader into a new writer, calls `encrypt`, and only then writes the file.

```python
reader = PdfReader("watermarked.pdf")
writer = PdfWriter()

for page in reader.pages:
    writer.add_page(page)

writer.encrypt("userpassword", "ownerpassword")

with open("encrypted.pdf", "wb") as output:
    writer.write(output)
```

The `encrypt` call takes two passwords: the user password comes first and the owner password comes second.